**Why Claude Code might ignore `ANTHROPIC_PROFILE`**

Suppose you set `ANTHROPIC_PROFILE`, or both Workload Identity Federation variables (`ANTHROPIC_FEDERATION_RULE_ID` and `ANTHROPIC_ORGANIZATION_ID`), and Claude Code still authenticates some other way. One thing to check is where the session runs. Anthropic profiles, the named credential files under the Anthropic configuration directory, and federation variables go unread in three environments: a cloud session, Claude Desktop, and a run started with `--bare`, which is called bare mode.